Platform support for fast mode, the premium Claude setting for more output tokens per second, covers the Claude API, Microsoft Foundry, Claude Models on Google Cloud (Anthropic managed) and Claude Models on Google Cloud (Google managed). Which models qualify depends on the platform. Two of the four have their own rules. Microsoft Foundry has separate model IDs ending in `-fast`, and requests omit `speed`. On the Google managed platform, rate limits and quotas are handled by Google Cloud.